While reviewing a colleague's pull request, Mei notices that the function which places employees into access groups sends no version header. Their retail company uses Claude Enterprise, and she wonders whether the omission is a bug.

For the Add RBAC Group Member endpoint of the Claude API (`POST /v1/organizations/rbac_groups/{rbac_group_id}/members`), the `anthropic-version` header is an optional string, so a request without it does not lack a required header. If Mei wants the code to state a version explicitly, the value used in Anthropic's example request is `2026-10-21`:

```bash
-H 'anthropic-version: 2026-10-21'
```

With or without that header, the endpoint adds a User to an RBAC Group, serves Claude Enterprise organizations only, and cannot modify groups of source type `"scim"`, which an identity provider provisions.